**Analyzing revenue, refunds, and transaction patterns with an agent**

Revenue, refunds, and transaction patterns are the three things an agent can analyze for a Paddle user, and producing reports is part of the same capability. The claim is made by the Paddle plugin's page on the Claude marketplace. To do this work, the agent connects over HTTPS to the remote Model Context Protocol (MCP) server known as the Paddle MCP server.